**One application, several clouds: where a refused turn can change models**

A team that runs Claude on more than one cloud may want a second model to take over refused turns on each of them. Microsoft Foundry, Claude Platform on AWS, the Claude API, Amazon Bedrock and both kinds of Claude Models on Google Cloud (Google managed and Anthropic managed) allow it, all at beta status. Two exceptions concern Amazon Bedrock. AWS GovCloud doesn't have it, and bedrock-runtime callers must use InvokeModel instead of Converse. The capability is refusal handling with Resumable Messages.